If a mod that an organization requires stops running in Claude Code, work is halted for as long as the engine reports it: prompts, commands, model requests, tool calls and agents are refused regardless of who starts them. A plugin that the person installed loses nearly all its calls on `$`, even reads. Two things carry on. Hooks of the organization's other plugins keep judging when they need no tool or model, since those plugins retain their remaining calls, and the message about the halt bypasses the person's plugins in the user tier. The built-in copy of the sec-default mod enforces this state, called a stop.